**My role can't view spend, and our organization has neither the Analytics API nor the Compliance API turned on. Is tagging our classic claude.ai project impossible?**

It's still possible, just without the API. The project tag endpoints on Claude Platform (beta, header `ce-project-tags-2026-10-09`) need a project ID, and the three sources for a classic project's ID are the spend CSV export, the Claude Enterprise Analytics API, and the Compliance API's List projects endpoint. In your situation, all three are closed to you.

The alternative is to tag the project in claude.ai itself. Someone who can edit the project can add the tag there, so ask a person with edit access to do it.